**Opening the shortcut help panel in Claude Code**

A help panel of keyboard shortcuts is one keystroke away in Claude Code, as long as nothing has been typed into the prompt yet. The key that shows or hides it is the question mark, `?`. If a draft is already in the input field, the panel does not toggle, and the keystroke adds a literal `?` to the text.